The `finally` block in Anthropic's example Python async tool loop for the Claude Messages API does the cleanup when the loop stops, even after a failed request or an error during a wait. It adds to `messages` the final results that the loop didn't send. For each call that is still running (last answered with `status: "running"`), it stops the underlying work and ends the call with a `failed` result in `messages`.